**Questions and answers: Claude Tag and enterprise administration in the Anthropic Go SDK**

*Which organizations are the Claude Tag endpoints for?*
Version 2.3.0 of the Anthropic Go SDK (`anthropic-sdk-go`), released 2026-10-23, added them for Claude Enterprise organizations.

*How do I set the instructions of a Claude Tag Bundle from Go?*
Use Update Bundle, which was added in 2.10.0 (2026-11-16). From that release on, Bundle also returns its instructions, so a program can read back what it set.

*Where does `reply_mode` live?*
It is part of the Claude Tag Slack channel settings and arrived in 2.9.0 (2026-11-10).

*Can I measure Claude Tag use?*
Release 2.9.0 added Claude Tag metrics to the analytics summaries and users reports. Generally available methods for analytics, spend limits and role-based access control (RBAC) had come a week earlier, in 2.5.0 (2026-11-02).

*Which usage and cost reports should I choose?*
The reports by dimension, introduced in 2.2.0 (2026-10-23) together with message thread support. That release marked the older reports as legacy. Filtering and grouping by parent organization followed in 2.8.0 (2026-11-09).

*What else can an administrator do from Go?*
Telemetry destinations and their test endpoint reached the Admin API in 1.81.0 (2026-10-14), and workspace rate-limit updates in 1.83.0 (2026-10-20). Signing organization members out everywhere became possible in 2.7.0 (2026-11-05). For RBAC roles, read `display_name`: version 1.79.0 (2026-10-07) added it and deprecated `name`.